A suggestion to sign up free for Poptin's own service, or a mention of the plans Poptin charges for, can turn up in the results of a Claude plugin that audits Wix Stores URLs. That possibility is disclosed in advance on the plugin's page in the Claude marketplace. The plugin in question is WiX Stores Sales & CRO - Automations.app.